An API key that has been revoked or deleted no longer authenticates calls to the Claude API. A key in an invalid format fails too, as does a request that arrives without its credential header, `x-api-key` or `Authorization`. All of these problems surface as HTTP 401 with the error type `authentication_error`, and the credential needs fixing because retries don't apply.